**AI Fluency for Scientists (beta): overview**

AI Fluency for Scientists (beta) is a course on Claude Academy. It is a structured program that teaches scientists how to approach their work in an AI-fluent way. The course contains 40 lessons and takes about 3 hours in total. Finishing it does not earn a completion badge, and the course is labeled as a beta.